**I'm new to video and assumed Descript's Underlord is mainly for pros who publish constantly. Who does Descript think benefits most?**

Descript's team says the most meaningful impact of Underlord, its Claude-powered editing agent, is expanding who can make videos in the first place, rather than efficiency gains for power users. Rachel Bloch Mellon, Descript's Head of AI Engineering, said: "Underlord might make a pro user who produces five videos a week much more efficient." She called it "an even bigger unlock" for the teacher who wants to make engaging content for students but has no time to learn complex NLE software, and for the time-constrained small business owner who wants to elevate their brand messaging.